FactSet AI-Ready Data, which connects FactSet's financial data and analytics to Claude and is listed in the Claude marketplace, includes two screener tools. One is `FactSet_CompanyScreener` and the other is `FactSet_FundsScreener`. The listing also names a separate tool, `FactSet_FundsETF`, so two of its 24 tools have "Funds" in their names.